What began as one woman's knitting-pattern generator now has three collaborators, and she'd like a program to look after workspaces. She still uses the individual Claude Console account she opened on day one.

Her first step is structural. An individual Console account can't create an Admin API key, and using the Admin API, which manages members, invites, and workspaces, requires setting up an organization.

Once the organization exists on `platform.claude.com`, a program can manage it with either of two credentials, and both reach the whole organization:

- **A Console Admin API key:** a stored secret that belongs to the organization, not to a person.
- **A token with the `org:admin` scope:** a short-lived credential that acts as a person or a service account.

Creating the key takes the admin role in that organization.